An incident-investigation bot digs through server logs for on-call engineers. Its system prompt dates from an earlier, more talkative model, and it still contains this line:

```text
hold all findings for the final response
```

Now on Claude Fable 5.1, the bot says almost nothing while it works. The developer's instinct is to append "keep the user informed" to the bottom of the prompt.

The older line should go first. Some earlier models gave frequent updates while working, and developers wrote instructions to quiet them. Claude Fable 5.1 by default writes fewer user-facing updates in long tool-calling turns than Claude Fable 5, and such lines suppress narration.

After confirming that the client receives progress updates at all, the developer audits the prompt and removes every instruction of this kind. Only if the bot is still too quiet does she add a short system prompt line asking for updates.